**Comparison: Vercel MCP's stated capabilities and its tool names**

The Claude marketplace entry for Vercel describes one product in two ways: through a sentence about what users can do and through a list of tools, the named operations that the product provides. The product is Vercel MCP, the official MCP server from Vercel, which users can add to Claude as a connector in order to analyze, debug, and manage projects and deployments.

The entry says that the server lets users search and navigate documentation, manage projects and deployments, and analyze deployment logs, and that all of this happens in one place. Its seven tools can be sorted by the subject that each name mentions.

| Subject | How the entry's description mentions it | Tools named for that subject |
|---|---|---|
| Documentation | Search and navigate documentation | `search_vercel_documentation` |
| Projects | Manage projects | `list_projects`, `get_project` |
| Deployments | Manage deployments and analyze deployment logs | `list_deployments`, `get_deployment`, `get_deployment_events` |
| Teams | Not mentioned in the description | `list_teams` |

Several patterns show up in this arrangement. Projects and deployments each have a matching pair of names, a plural `list_` tool and a singular `get_` tool. Deployments have a third tool, `get_deployment_events`, which makes them the subject with the most tools. Documentation has the only tool whose name starts with `search_`, and it is also the only one with Vercel in its name. Teams appear in the tool list through `list_teams`, although the entry's description of Vercel MCP speaks only of documentation, projects, deployments and deployment logs.